**Q: Writing a setup script that builds Anthropic's `ant` CLI from source. What does it have to check, and where does the binary end up?**

Check the Go version first, because installing the `ant` CLI from source requires Go 1.26.11 or later. With that in place, the install is one command:

```bash
go install github.com/anthropics/anthropic-cli/v2/cmd/ant@latest
```

The binary is placed in `$(go env GOPATH)/bin`. Your script should add that directory to `PATH` if it is not already there:

```bash
export PATH="$PATH:$(go env GOPATH)/bin"
```

Note the `v2` segment in the module path when you copy it. After these steps, `ant auth login` signs you in for local development with the Claude Managed Agents beta.